The claude-code-action runs Claude's pull request review inside your own CI. It is the option to choose over the managed Code Review service in two cases: when you need control of the pipeline, or when you want API calls routed through your own cloud agreement. Where needed, its model calls can go through Amazon Bedrock, Google Cloud's Vertex AI, or Microsoft Foundry.